On Tuesday, event planner Lukas worked out a final seating plan with Claude in one chat of his conference project. On Thursday he opened a new chat in the same project, asked for place cards based on that plan, and found that he had to supply the details again.

This follows from how Claude projects work: context is not shared across separate chats within a project unless the information is added to the project knowledge base. Being in the same project does not by itself carry one chat's content into another. The knowledge base, which holds the content uploaded to the project, is what Claude uses across all of the project's chats. To make the seating plan available everywhere, Lukas saves it as a document or text file and uploads it to the project knowledge. Claude then considers it automatically in each chat inside the project.